The Squarespace plugin is a listing in the Claude marketplace, found at claude.com/marketplace/plugins/squarespace. It covers two kinds of work inside Claude. One is finding a domain name for a new idea. The other is running a Squarespace store, specifically its orders, products and customers. The listing page carries an "Add to Claude" link and names the tools that the plugin provides.